An event-ticketing company's operations agent was told to "delegate whenever possible". Now, when someone asks it to change a door time in one config file, it writes out a briefing, starts a helper and picks up the report a turn later.

That overhead is built into delegation in Claude Managed Agents (beta). In a multiagent session, each handoff from the coordinator costs a round-trip. It also costs a re-briefing, because the subagent sees nothing of the coordinator's conversation and has to be told the path, the constraint and what to report. For a small single-step task, that makes delegation a poor fit.

The coordinator's `system` prompt is where to draw the line. Replace "whenever possible" with something like: "Make single-file edits yourself. Delegate only work that splits into independent pieces or needs a lot of reading." Auditing seat maps for many venues still qualifies.